How long would this work take without AI, and how clear is the correct output? Asking those two questions gives a Claude user an early read on model choice. The longer the project and the less obvious the right answer, the more a higher-capability Claude model tends to pay off. Other considerations still count, including what is at stake, whether the person can easily check the result themselves, and how soon the reply has to arrive.